An engineering consultancy on Claude Enterprise has hundreds of claude.ai projects. Its client-matter numbers live in a project accounting system, and the operations developer is tired of copying them across so that finance can bill clients for Claude spend.

His problem matches the cases that project tags are built for. Project tags, in beta for Claude Enterprise organizations, are labels on claude.ai projects that reports use to group usage and cost, and the Admin API can set them. They fit when an organization:

- needs to charge Claude spend back to a cost center, a client-matter number or another code
- wants one total for a group of projects
- keeps its codes in another system and wants claude.ai to match it
- has too many projects to tag by hand in claude.ai

The developer can have the accounting system set each project's matter number through the Admin API.